**My UI renders every `text` block, so whatever Claude says before it starts waiting on a job will show up. Right?**

Not reliably. The Claude API's wait tool (`wait_20261101`) lets Claude wait for the result of an async tool call, which is a slow custom tool call that your application answers right away and completes later. On models that support async tools, the text Claude writes before a `wait` call doesn't always arrive at your application as a `text` block.

An interface that displays only `text` blocks can therefore miss what Claude wrote just before waiting. Don't build on the assumption that each response with a `wait` call includes a `text` block to show the user.